**`claude_project_file_deleted` and `claude_project_file_deletion_failed`**

`claude_project_file_deleted` (object `ClaudeProjectFileDeleted`) is the Compliance API activity recording that a file was deleted from a Claude project. It requires `claude_file_id` for the file and `claude_project_id` for the project it was deleted from, such as "claude_proj_01HX...". Its counterpart, `claude_project_file_deletion_failed` (object `ClaudeProjectFileDeletionFailed`), records that a request to delete a file from a Claude project failed. Both are returned by `GET /v1/compliance/activities`.